**Q: I've got five product pages open and want one comparison. Must I show them to Claude in Chrome one at a time?**

There's no need, because Claude in Chrome can manage several browser tabs simultaneously. The extension has a designated tab group for Claude. Drag your five tabs into that group, and Claude can view and interact with all of them at once.

You can then ask for the comparison without flipping between tabs to gather the information by hand. Claude in Chrome is a Google Chrome extension available on paid plans: Pro, Max, Ultra, Team, and Enterprise.